Claude Desktop 3.1623.0 marks a change in how Claude Console sign-in works for the Claude API on 3P. Earlier versions created a personal API key in the Console organization when a user signed in, and the app doesn't delete those keys. A device that signed in that way and then updates to 3.1623.0 or later keeps using its key until one of three things happens: the key is revoked in Claude Console, the user signs out, or `enforceConsoleSignInOrgList` is set to `true`. The device's next sign-in creates no key.